**Q: I already gave Claude my phone number and typed in a code when I signed up, so two-step verification must be on already, right?**

No. The phone verification you complete when creating a Claude account is a separate thing from two-step verification by text message. Two-step verification is the feature that texts you a six-digit code each time you sign in with email, Google, or Apple, and you turn it on yourself. That can only be done in a web browser, at claude.ai under Settings > Account. It's available on Free, Pro, Max, Ultra, and Team plans, and not for users in an organization on the Enterprise plan or one that requires single sign-on (SSO).